**`rag_chain_of_thought_classify`**

`rag_chain_of_thought_classify` is a Python function in the Claude Cookbook guide "Classification with Claude". It keeps the retrieval-augmented generation (RAG) prompt, with its categories, ticket and retrieved examples, and changes the closing instructions. Claude Haiku 5.5 is told to think step-by-step in scratchpad tags, consider all the information, build a concrete argument, and then give the category. The prompt ends with:

```text
First you will think step-by-step about the problem in scratchpad tags.
You should consider all the information provided and create a concrete argument for your classification.
Respond using this format:
<response>
<scratchpad>Your thoughts and analysis go here</scratchpad>
<category>The category label you chose goes here</category>
</response>
```

The request still passes `stop_sequences=["</category>"]`.